An application that decides for itself when to summarize a long Claude Opus 5.6 conversation has two jobs. First, it gives the summary request enough room, setting `max_tokens` there to no less than 16,000 (64,000 plus streaming if effort is `xhigh` or `max`). Second, it copes with the case where the model returns no summary. These two steps describe on-demand compaction, one mode of the Claude API's compaction feature, which is in beta.

```json
{ "max_tokens": 16000 }
```